**Replay evidence with no message text**

Token counts, digests, request ids, statuses, entries, headers and file names document how a replay went without exposing what users wrote. A report limited to those items can be shared, provided you first search it for a piece of your key or token. When testing whether Claude Opus 5.5 keeps its earlier `thinking` blocks valid, you get such a report from the `--json` option of `drop_block_probe.py`, the preserved-thinking probe for the first-party Claude API.